**Mandating, offering or hiding a plugin**

A Claude Enterprise organization has four levels of access for a plugin it owns. To install it with no option to remove it, use `required`. To install it while letting members remove it, use `auto_install`. Letting members install it on request is `available`, and hiding it is `not_available`. The Plugins API calls these installation settings. You will find them in fields named `installation_preference`, and also in `organization_installation_preference` and `default_installation_preference` on the plugin and marketplace (plugin container) objects.